Beta-banner tunnels and alpha-release tunnels are two kinds of research preview MCP tunnel in Claude Enterprise, and each has its own migration path. A tunnel whose page carries the banner "This is a beta tunnel" has no in-place upgrade. It is replaced by a new tunnel, which comes with a new domain. A tunnel running a `3.0.0-alpha` release of the chart is upgraded instead, and its ID, domain, and connectors stay the same. The alpha upgrade has one cost to plan around: it can cut long calls.